**A weekly chat digest with a hidden dependency**

Every Friday, a bot at a concert-promotion company posts which plugins and connectors the staff have and which connector requests exist. The bot calls only the Admin API, so its developer assumes that a colleague's plan to switch off activity recording has nothing to do with it.

It does. The bot's key reads plugins, connectors, and connector requests using the `read:compliance_org_data` scope, and that works only while the Compliance API is on. With the Compliance API off, keys can't use that scope to read them through the Admin API, even though the call goes to a different API.

The interruption is temporary: once the **Compliance API** toggle is on again, keys can read them again. The developer can pause the Friday post for the off period and restart it afterward.